**Question:** I'm starting my first Model Context Protocol project. The Claude Academy course on Claude with Google Cloud's Vertex AI writes both a server and a client, so I assume every MCP project needs me to build both halves?

**Answer:** No. In a typical Model Context Protocol (MCP) project, a developer implements either an MCP client or an MCP server, not both. The server is the side that offers functionality such as tools, and the client is the side that lets an application communicate with a server and use that functionality. The Claude Academy course builds the two in a single project only so that learners can watch them work together. Treat that arrangement as a teaching device, and expect your own project to normally cover just one of the two sides.